**Reading the response of a Claude API archive call**

After `POST /v1/environments/{environment_id}/archive` returns HTTP 200, the sample body identifies the environment through `id`, `name` and `description`, for instance `"name": "python-data-analysis"`. It carries `created_at`, `updated_at` and `archived_at`, holds the environment's settings in `config`, and includes a `metadata` object, which is empty in the sample. Two more fields complete it: `"type": "environment"` and `"scope": "organization"`. Together these form the `BetaEnvironment` object as shown in the example for the beta Archive Environment endpoint.